The "WebSockets 5-Minute Preflight Runbook" is a file in the Zoom plugin, a partner-built Claude plugin for planning, building and debugging Zoom integrations, kept in the anthropics/knowledge-work-plugins GitHub repository. It sits at `skills/websockets/RUNBOOK.md` inside the plugin and is meant to be used before deep debugging, so that common Zoom WebSockets failures are caught quickly. The runbook calls itself a recommended operational convention, not a required skill file, and notes that the standard entrypoint for an agent skill is `SKILL.md`.